A language-tutoring chat app saves only the visible text of each reply and sends that text back as history. The team has just let its main model consult a second model through the Claude API advisor tool (beta `advisor-tool-2026-03-01`), and the text-only habit now discards part of every response.

Each consultation appears in the response as an `advisor_tool_result` block. In a multi-turn conversation, the full `response.content`, with those blocks included, belongs back in `messages` on the next turn. In Python:

```python
messages.append({"role": "assistant", "content": response.content})
```

Appending everything also handles encrypted advice. An advisor such as Claude Opus 5.6 returns its payload under `encrypted_content`, which the app cannot read and can only replay. Filtering the response down to text would drop that block.